# Design note: what `read:compliance_org_data` exposes

**Context.** An integration for a Claude Enterprise organization reports on organization structure and settings. It authenticates with a Compliance Access Key, and the candidate scope is `read:compliance_org_data`.

**Reach in the Compliance API.** The scope covers organization names, types, roles and groups, and the effective settings in force for organizations under the parent organization. Security posture is included as well: the current results of most of an organization's security controls, with the attestations shown in the response.

**Reach in the Admin API.** The same scope reads the organization's plugins and plugin marketplaces, which includes members' personal plugins and their files. It also reads the organization's connectors and members' connector requests (in beta). These results identify members. They carry user IDs, and some carry names and email addresses.

**Gaps.** User listings and group membership are outside this scope and require `read:compliance_user_data`. Learning who made a Security posture attestation requires both scopes on the key, which then reads a user ID where the endpoint returns it.

**Cost of filling the gaps.** Adding `read:compliance_user_data` does more than unlock user lists and group members. It also opens user chats, messages, files, projects, session metadata, session transcripts and user preferences.

**Decision.** The report needs structure and settings only, so the key carries `read:compliance_org_data` alone. A Compliance Access Key's scopes are immutable, so a later need for group members would be met by creating a new key with both scopes and then deleting this one.